**Claude apps gateway samples for different customer environments**

For Claude apps gateway samples that cover various customer environments, there is a collection maintained by AWS. It is related to the reference deployment in the `examples/gateway/aws` directory of anthropics/claude-code, which links to it, but it lives in a different GitHub repository. That repository is aws-samples/anthropic-on-aws, and the samples are in its `claude-apps-gateway` directory: https://github.com/aws-samples/anthropic-on-aws/tree/main/claude-apps-gateway.